**Q: I know Go pretty well but have never touched the Model Context Protocol. What do I actually end up with if I follow the Go version of the "Build an MCP server" tutorial?**

A: You end up with a small weather server written in Go. It exposes two tools, `get_alerts` and `get_forecast`, and both pull their data from the National Weather Service API. In the Model Context Protocol (MCP), a tool is a function the LLM can call with the user's approval. Once the server is built, you connect it to an MCP host, which in this tutorial is Claude for Desktop. MCP servers can connect to any client, and Claude for Desktop was chosen for simplicity. The tutorial assumes you are familiar with Go and with LLMs like Claude.